**`CompletedTask.result` (MCP Tasks extension)**

The `result` field of `CompletedTask` holds a task's final output in SEP-2663, the Model Context Protocol (MCP) Tasks Extension proposal created 2026-04-27. Its structure matches the result type of the request that started the task. A task created from a `CallToolRequest` therefore returns the `CallToolResult` structure. The TypeScript declaration types the field as a `JSONObject`:

```ts
export interface CompletedTask extends Task {
  status: "completed";
  result: JSONObject;
}
```

Because the SEP is Final and historical, the current MCP specification is the authority on requirements.